**We want our Claude Enterprise MCP tunnel on three Linux VMs. Do I repeat the full Docker Compose setup three times and call it production-ready?**

No on both counts. Set up the first host with the deployment files: `.env`, `docker-compose.yaml`, and the `config` and `data` directories. For the second and third VMs, follow the add-a-host procedure, which copies the first host's files, rather than running the full setup again.

On readiness, treat those files as a reference deployment. Adapting it to your organization's security requirements is your responsibility, so review the files against those requirements before you rely on them.